# Acceptance criteria: live answer panel for a tutoring app

**Background.** The panel streams answers from `claude-sonnet-5-5` on the Claude API. Requests send the beta `server-side-fallback-2026-07-01` and a `fallbacks` value, so a refusal from a safety classifier leads the API to retry on another model. This server-side fallback applies to streams as well as to ordinary calls: the model that begins an answer may not be the one that completes it.

**Story.** As a student, I see the answer appear live and can tell which model wrote it.

1. *Live text.* Given an open stream, text is rendered as it arrives, without waiting for the end.
2. *Handover marker.* Given that another model takes over mid-stream, the panel draws a visible divider at that point.
3. *Attribution.* Given a finished stream, the footer names the model that answered, determined from the response and not copied from the request.
4. *Length.* The panel tolerates output longer than `max_tokens`, because that limit applies to each attempt separately.
5. *Missing reasoning text.* When a Claude Sonnet 5.5 request with `between_tools` thinking falls back to Claude Sonnet 5, that attempt runs with `thinking: {"type": "disabled"}` and returns no thinking text. The panel must not wait for any.

**Support hook.** A response from a model that nobody expected is a known troubleshooting case for server-side fallback. To make such reports answerable, the app logs the requested model, the `fallbacks` value and the answering model together. With `"default"`, the refusal's category picks the model, and Anthropic can change that routing.